The initiating-coverage skill in anthropics/financial-services, which builds equity research initiation reports in five tasks, declares: "THIS SKILL OPERATES IN SINGLE-TASK MODE ONLY." Under that rule Claude is told to execute exactly one task per user request, deliver that task's outputs and confirm completion. Claude must then wait until the user explicitly requests the next task. Chaining several tasks together automatically is forbidden.